# Decision Guide: Choosing Metrics for a Private Equity Target

The unit-economics skill in the private-equity plugin of Anthropic's anthropics/financial-services repository has Claude identify a target's revenue model before anything else. This guide matches situations to the measures that the skill prescribes.

**If the target sells SaaS or subscriptions,** center the analysis on annual recurring revenue (ARR), net retention and cohorts. ARR by cohort is a vintage analysis of how each annual cohort retains and grows.

**If it sells recurring services,** look at contract value, renewal rates and upsell.

**If it earns by transaction or usage,** examine revenue per transaction, volume trends and take rate. For usage-based models, consumption trends and expansion patterns take priority over traditional ARR metrics.

**If it mixes models,** break the business down by revenue stream.

**If some revenue comes from professional services,** evaluate that revenue on its own. The skill's reasons are that it does not recur and that its margins are typically lower. Splitting revenue by type (recurring, non-recurring, professional services) and gross margin by stream (subscription, services, other) are both among the core metrics.

**To test dependence on a few buyers or on contract terms,** compute the top 10/20/50 customers as a percentage of total revenue, and review the distribution of annual contract value (ACV), the multi-year percentage and the auto-renewal percentage.

**To size losses and growth in the existing base,** report logo churn, the percentage of customers lost, and dollar churn, the percentage of revenue lost, because the two often differ. Add the expansion rate, which is upsell plus cross-sell as a percentage of beginning ARR.

**To trace profitability,** follow the margin waterfall from Revenue to Gross Profit to Contribution Margin to EBITDA, and ask what it costs, fully loaded, to acquire, serve and retain a customer.